# Code review: a Create Workspace body with four mistakes

A pull request adds this JSON body for the Claude API's beta endpoint `POST /v1/organizations/workspaces`, which creates a Workspace:

```json
{
  "name": "",
  "display_color": "#F80",
  "tags": { "anthropic-owner": "dana" },
  "data_residency": {
    "allowed_inference_geos": ["us"],
    "default_inference_geo": "global"
  }
}
```

**Comment 1, `name`.** This is the one field the endpoint requires, and it must be between 1 and 255 characters long. An empty string falls below the minimum. Everything else in the body is optional, as are `external_key_id`, `inference_data_privacy` and `user_profile_id`, which this body leaves out.

**Comment 2, `display_color`.** The color shown for the Workspace in the Anthropic Console has to match `^#[0-9A-Fa-f]{6}$`, with 7 characters at most. The three-digit shorthand `#F80` does not match. Write all six hex digits.

**Comment 3, `tags`.** User-defined string pairs are fine, but tag keys may not begin with `anthropic`. Rename the key.

**Comment 4, `data_residency`.** `default_inference_geo` is the geo applied when inference requests omit the parameter, and it must be a member of `allowed_inference_geos` unless that field is `"unrestricted"`. Here `"global"` is missing from `["us"]`. Deleting the line would not help, since the field defaults to `"global"`. Either set the default to `"us"`, add `"global"` to the list, or replace the list with the string `"unrestricted"`, which allows all geos. A list can contain only `"global"` and `"us"`.

The revised body:

```json
{
  "name": "Internal Tools",
  "display_color": "#FF8800",
  "tags": { "owner": "dana" },
  "data_residency": {
    "allowed_inference_geos": ["us"],
    "default_inference_geo": "us"
  }
}
```